Oskar runs infrastructure for a company that makes farm equipment firmware. Claude fixes pull requests on the company's own runners, and the build needs a login for a private package registry. He stored the login in his Claude organization, switched it on, and expected the runners to use it.

Two features are involved. PR Steward pushes commits to address review feedback and attempts to fix failing checks, and a Claude Tag bundle holds credentials that PR Steward can use once its **PR Steward** switch is on. For Oskar's setup the switch alone isn't enough: in a self-hosted environment, PR Steward can use a bundle only through a self-hosted Agent Proxy.

Oskar needs that Agent Proxy in place before the login is usable. Git and GitHub limits apply behind a self-hosted Agent Proxy, so he checks them for PR Steward's pushes.